**Why an Owner shouldn't free tunnel or certificate slots alone**

Both ways of making room for Claude Enterprise MCP tunnels can break something in use, so an Owner does them with whoever runs the tunnel stack. A removed tunnel is archived for good. A revoked certificate authority (CA) cuts off every install still relying on it at once, and requests keep failing until the CA is replaced or an Owner adds it back. These cleanups answer two claude.ai messages: "Limit of 10 tunnels reached" and "Limit of 2 certificates reached".